Five minutes may be the most that your application is willing to hold a `wait` call before answering it. With async tools on the Claude Messages API, available on Claude Opus 4.8 and newer models, you can announce such a limit in the wait tool's entry in `tools`:

```json
{ "type": "wait_20261101", "name": "wait", "max_wait_seconds": 300 }
```

Claude is told the value, but the API won't cut a wait short, so your own code must apply the limit. The optional property is `max_wait_seconds`, an integer from `1` to `86400`.